Status `200` and status `206` are the two responses that storage uses when serving a file download for a Claude connector through the experimental `io.modelcontextprotocol/files` MCP extension. Status `200`, with the entire file as the body, answers a `GET` for the whole file. Status `206` answers a `GET` that carries a `Range` header, and it comes with the requested bytes and a `Content-Range` header. Storage without support for partial responses replies `200` with everything, at the cost that files too large for one request can't be fetched.